Cents spent divided by tokens consumed is a usable Claude API price when a fetch of Anthropic's Pricing page has failed. For a given model, take the cost amount in cents, find the token count that corresponds to it over the same date range, and divide. Leave out anything billed under the `priority` service tier, whose token cost shows as zero. The result is called the effective realized rate. Its inputs come from `GET /v1/organizations/analytics/cost` and `GET /v1/organizations/analytics/usage` in the Usage and Cost Analytics API, which requires an organization credential that individual accounts don't have.